**Q: If we migrate from `claude-sonnet-4-6` to `claude-sonnet-5-6`, does Linked billing move to a different release stage?**

It stays the same. Linked billing, which lets customers pay for your product's Claude usage through their own Claude organization, has beta status on the Claude API's Messages API, and that beta covers every model. Both `claude-sonnet-4-6` and `claude-sonnet-5-6` are supported, and requests to either that send `billing_policy` need the `user-profiles-billing-2026-10-01` beta header.

Plan with the beta status in mind whichever model you pick. Linked billing is part of Claude Platform OAuth, a Beta Service: its endpoints, parameters and behavior can change during the beta, and it might not be suitable for production use.